Four tools make up a golf-coaching app for Claude. Searching is covered by `search_golf_coaches` and `search_golf_programs`, a coach's open times by `get_golf_coach_availability`, and reserving a session by `book_golf_lesson`. They line up with the app's stated uses of comparing coaches, checking availability and booking lessons with PGA of America Golf Professionals. This tool set belongs to PGA – Play Golf, listed in the Claude marketplace.